`resultType` is a string field of the Model Context Protocol (MCP) `Result` type, and `InputRequiredResult` inherits it. Its value states what type of result the object is, which lets the client determine how to parse it. In the schema's `InputRequiredResult` examples the value is `"input_required"`. Any server implementing protocol version 2026-07-28 MUST include `resultType`; servers on earlier protocol versions do not send it.